**Why Anthropic's product team layers plugins**

Each of the four teams in Anthropic's guide "How teams at Anthropic use Claude Cowork" followed one pattern: start with a specific pain point, build a plugin, iterate. The teams were finance, legal, sales and product. What sets the product team apart in the guide is plugin stacking, the use of several Claude Cowork plugins together rather than one plugin for product managers. The guide calls this the biggest unlock for that role.

The team's stack consists of the productivity, data, sales and product plugins. With all four in place, Claude has organizational context, real usage data, actual customer quotes and a framework for turning them into a product requirements document (PRD), all at the same time and in the same session.

Anthropic argues that the benefit compounds. A plugin taken singly is already useful, yet the layered set amounts to more than its parts, and the stated reason is that what one plugin knows informs the rest. In the guide's illustration, a complaint that a customer raised arrives through the sales plugin and influences a prioritization call in the product plugin, while the data plugin's usage data grounds that call.

The consequence that Anthropic reports for its product managers concerns where their effort goes. Once the stacked plugins take on collecting data and drafting the PRD, the job moves from gathering to deciding. The guide records a similar change for Anthropic's legal team, whose regulatory monitoring went from reading everything and hoping to catch what mattered to reading what Claude flagged and deciding.